How can a team cut down on inconsistent results once its Claude workflow runs at scale? One answer is to narrow what each prompt has to do. When a prompt covers a single subtask instead of an entire complex task, inconsistency errors across the scaled workflow are reduced. The team gets there by breaking the complex task into smaller, consistent pieces and giving each piece its own prompt. Developers know this approach as chaining prompts.